**Q: These dated tool names confuse me. Can I assume the date in something like `text_editor_20250429` is the day the TypeScript SDK started supporting it?**

No, go by the SDK version. In the Anthropic TypeScript SDK, the additions were:

- web search: 0.50.0 (2025-05-09), also listed for 0.41.0 (2025-05-07)
- `text_editor_20250429`: 0.53.0 (2025-06-04)
- `text_editor_20250728`: 0.58.0 (2025-08-05)
- `code-execution-2025-08-26`: 0.61.0 (2025-09-02)
- `web_fetch_20250910`: 0.62.0 (2025-09-10)

Only `web_fetch_20250910` reached the SDK on the date in its name. Support for `text_editor_20250429` came more than a month after April 29, and `text_editor_20250728` and `code-execution-2025-08-26` each came about a week after their dates. Version 0.62.0 was the first release to include the whole list.